**If summarizing fails, the thread just keeps answering, right?**

I assumed that on a Claude message thread with the `compact_20260112` edit (beta, `pause_after_compaction` set to `true`), a failed summary means a normal reply.

*Answer:* It doesn't. The API stops at the token trigger even when it writes no summary. You get a `compaction` block whose `content` is `null`, with `stop_reason` `"compaction"`, or `"refusal"` if safeguards blocked the summary. Because the stop reason varies, look for the block instead of testing `stop_reason` alone. With the Python SDK:

```python
block = next((b for b in response.content if b.type == "compaction"), None)
if block is not None and block.content is None:
    print("Trigger reached, but no summary was written")
```

Don't start a thread from such a block.